A researcher's Go program drafts literature summaries. When a long answer stops early, he thinks of finishing it on a different model, and of dropping one of the MCP servers the assistant was consulting.

A resume on a message thread (beta) in the Anthropic Go SDK does not allow those changes. A resume continues a turn that stopped early, through a `Send` with no messages when the `resumption-2026-10-08` beta and `Resumption` are enabled. It must keep most request fields the same, including its model, user profile, workspace and which MCP servers it uses. If the turn began on `anthropic.ModelClaudeSonnet5_6` with two MCP servers, the resume stays on that model with the same two servers, the same user profile and the same workspace.